**Private Bedrock traffic from Claude apps gateway on AWS**

Model requests that Claude apps gateway sends to Amazon Bedrock on behalf of Claude Code users can stay off the public path. Two steps accomplish this in the worked ECS Fargate example: create an interface VPC endpoint for `bedrock-runtime`, then set the Bedrock upstream's `base_url` field to point at that endpoint. The upstream is the `provider: bedrock` entry under `upstreams` in `gateway.yaml`. Internet egress cannot be removed entirely afterward, because it is still needed for the identity provider that handles sign-in.